**`$ARGUMENTS[N]` and `$N` in Claude Code skills**

`$ARGUMENTS[N]` gives a Claude Code skill one argument by position, counting from zero, and `$N` is its shorthand.

```yaml
---
name: migrate-component
description: Migrate a component from one language to another
---

Migrate the $ARGUMENTS[0] component from $ARGUMENTS[1] to $ARGUMENTS[2].
Preserve all existing behavior and tests.
```

Running `/migrate-component SearchBar JavaScript TypeScript` replaces `$ARGUMENTS[0]` with `SearchBar`, `$ARGUMENTS[1]` with `JavaScript`, and `$ARGUMENTS[2]` with `TypeScript`. The same sentence in shorthand reads `Migrate the $0 component from $1 to $2.`